**Hosting and registering the Daytona orchestrator**

The orchestrator of the claude-quickstarts Daytona demo, the app `daytona_webhook.py`, can be hosted anywhere that serves HTTPS and can reach the Daytona API. Fly, Render and a VM behind a tunnel are examples. Register its URL in the Console (Manage -> Webhooks) for the event `session.status_run_started`, in the same workspace as the self-hosted environment. The Console issues a `whsec_...` secret. Export it as `ANTHROPIC_WEBHOOK_SECRET` in place of the placeholder and restart.